**Get Workspace on Claude Platform on AWS**

Get Workspace, the beta endpoint that retrieves one Workspace, uses the regional host `aws-external-anthropic.$AWS_REGION.api.aws` on Claude Platform on AWS. The request is signed with AWS SigV4 using an access key ID and secret access key, and it also sends a session token and an `anthropic-workspace-id` header:

```bash
curl https://aws-external-anthropic.$AWS_REGION.api.aws/v1/organizations/workspaces/$WORKSPACE_ID \
    -H 'anthropic-version: 2026-10-21' \
    --aws-sigv4 "aws:amz:$AWS_REGION:aws-external-anthropic" \
    --user "$AWS_ACCESS_KEY_ID:$AWS_SECRET_ACCESS_KEY" \
    -H "x-amz-security-token: $AWS_SESSION_TOKEN" \
    -H "anthropic-workspace-id: $ANTHROPIC_AWS_WORKSPACE_ID"
```